**Uploaded files are missing from the Claude account-closing download**

If you uploaded files to your personal Claude account, don't expect to get the originals back in the copy provided at closing. Save any you want to keep before you confirm, because the account closes permanently and its data is later deleted under Anthropic's data retention practices. What you do receive is your chats, your projects, and your memory. This copy comes from the "Download your data" choice, which follows "Start fresh" when you close the personal account from a Team or Enterprise organization account.